A Stairwell customer drafting a long-range security plan wants to know how the vendor views the years ahead and what it intends to build. In Anthropic's case study on Stairwell, Ben Smith, the company's VP of Engineering, offered a forecast: "The number of attacks is only going to go up and our defenses have to get faster, automated, and better." At the time of the case study, Stairwell planned to expand Claude's capabilities across its platform. Its stated aim was for advanced threat detection to be accessible to all security professionals protecting critical systems rather than limited to seasoned experts. The customer should record these as Smith's prediction and Stairwell's plan, not delivered features.